The author of an older Model Context Protocol proposal (SEP) that lives in a GitHub Issue has nothing to migrate: it stays valid, and existing links to the issue still work. A maintainer may choose to copy such a historical SEP into `seps/` for archiving, with no obligation to do so. Newly written SEPs should cite file locations in `seps/`. These compatibility terms come from SEP-1850, the PR-Based SEP Workflow dated 2025-11-20, a Final proposal that omits later protocol changes.